The anthropics/k12-teacher-skills Code of Conduct gives one contact for reports: support@anthropic.com. It directs anyone who experiences unacceptable behavior, and anyone who witnesses it, to write to that address. The document belongs to Anthropic's GitHub repository of agent skills for K-12 teachers, the skills included with Claude for Teachers, and the behavior it calls unacceptable includes harassment, trolling and publishing others' private information without explicit permission.